"The page is open, but there's nowhere to put my key," writes the Organization Admin for a gardening-advice chatbot. He is on the Data retention page of the Claude Console with an AWS KMS key ARN on his clipboard.

Customer-managed encryption keys (CMEK) on Claude Platform live under **Encryption keys** on that same Data retention page, reachable directly at platform.claude.com/data-controls/retention#encryption-keys. When **Encryption keys** isn't showing, the fix is to open the dropdown menu at the top of the page and select **Organization**. From there he can click **Add key** and begin. CMEK must also be turned on for his organization. One exception applies: if his Claude Console sidebar shows **Account managed by AWS**, he follows the separate CMEK setup for Claude Platform on AWS instead.